**Dropping filesystem isolation while keeping network control in Claude Code**

A Claude Code user may want the sandbox to keep controlling outbound network traffic without isolating the filesystem. Version 2.1.216 made that combination possible. With the new option, filesystem isolation is skipped and network egress control continues to apply. The setting that does this is named:

```
sandbox.filesystem.disabled
```